A note-taking product lets people log in on its website with Claude, and the developer is about to register a second OAuth app just for its connector to keep things tidy. The risk is a customer who signs up on the web, later adds the connector, and ends up with a second, empty account.

The cause would be the identifier. With signing in with Claude (beta), every OAuth app hands out a different `sub` value for the same person. Two apps produce two identifiers, which can lead to two accounts in the note-taking product. The fix is to use one OAuth app in the Claude Console for the product and the connector alike, so the person's `sub` comes from the same app on both paths.